**Why is `web_fetch_requests` always zero in my Managed Agents usage?**

*My agent definitely fetched pages, yet `web_fetch_requests` shows 0. Bug?*

It is expected behavior. The Claude Managed Agents `session.usage` event, the cumulative usage snapshot for a session, includes a `server_tool_use` object with two counts: `web_search_requests` and `web_fetch_requests`. The second count is informational, and it currently always reads 0 because web fetch is not metered.

A zero in `web_fetch_requests` therefore says nothing about whether your agent fetched any pages, so don't build alerts or tests on that value. The other field in `server_tool_use`, `web_search_requests`, is the count to read for web searches made in the session.